A biostatistician is handed a colleague's project folder and asked to check how many patients the draft study calls for. He needs to find where the numbers and the background research were saved.

The colleague used the clinical-trial-protocol-skill from Anthropic's anthropics/healthcare repository, which stores all analysis data as JSON or markdown files in a `waypoints/` directory. Four of the JSON files there are:

- `intervention_metadata.json`: intervention info, status and initial context
- `01_clinical_research_summary.json`: similar trials, FDA guidance and recommendations
- `02_protocol_metadata.json`: protocol metadata
- `02_sample_size_calculation.json`: the statistical sample size calculation

The biostatistician opens `02_sample_size_calculation.json` for the patient numbers and `01_clinical_research_summary.json` for the similar trials that the research found. His check matters, because the skill's README says generated protocols do not substitute for professional biostatistician review.